Two Java version floors apply in Anthropic's Java SDK. The base SDK supports Java 8, while the helpers that convert Model Context Protocol (MCP) types to Claude API types require Java 17 or later. A service on Java 11, for example, must upgrade before using them. The build then lists two dependencies, shown here for Maven (Gradle takes the same pair):

```xml
<dependency>
    <groupId>com.anthropic</groupId>
    <artifactId>anthropic-java</artifactId>
    <version>3.27.0</version>
</dependency>
<dependency>
    <groupId>com.anthropic</groupId>
    <artifactId>anthropic-java-mcp</artifactId>
    <version>3.27.0</version>
</dependency>
```

The second one, `anthropic-java-mcp`, contains the client-side MCP helpers.